Tokens saved equals the original prompt size minus the edited prompt size, and in Python both numbers arrive on one response object. For Claude API tool result clearing (`clear_tool_uses_20250919`, a beta strategy that drops older tool results), the expression is `response.context_management.original_input_tokens - response.input_tokens`. The call that produces that response is `client.beta.messages.count_tokens`, shown below for `claude-opus-5-6`, where `history` holds the conversation being measured.

```python
client = anthropic.Anthropic()
history = [{"role": "user", "content": "Summarize what we have found so far."}]

edit = {
    "type": "clear_tool_uses_20250919",
    "trigger": {"type": "input_tokens", "value": 30000},
    "keep": {"type": "tool_uses", "value": 5},
}

response = client.beta.messages.count_tokens(
    model="claude-opus-5-6",
    messages=history,
    betas=["context-management-2025-06-27"],
    context_management={"edits": [edit]},
)

print(response.context_management.original_input_tokens - response.input_tokens)
```